**Lab exercise: provoke three `stop_reason` values with the Claude Python SDK**

Goal: see `max_tokens`, `stop_sequence` and `tool_use` in the Claude Messages API, where `stop_reason` is the response field that reports why generation ended. The steps are for requests that don't enable Resumable Messages (beta), which have their own handling for `max_tokens` and `tool_use`.

*Part 1: run out of room.* Ask a broad question with a tiny limit.

```python
client = anthropic.Anthropic()
response = client.messages.create(
    model="claude-opus-5-6",
    max_tokens=10,
    messages=[{"role": "user", "content": "Explain quantum physics"}],
)
if response.stop_reason == "max_tokens":
    print("Response was cut off at token limit")
```

Ten tokens truncate the reply from `claude-opus-5-6`. The value `max_tokens` says that the request's own limit ended the output. An application that reaches this branch should consider another request to continue the response.

*Part 2: stop on your own marker.* Pass custom strings in `stop_sequences`.

```python
response = client.messages.create(
    model="claude-opus-5-6",
    max_tokens=1024,
    stop_sequences=["END", "STOP"],
    messages=[{"role": "user", "content": "Generate text until you say END"}],
)
if response.stop_reason == "stop_sequence":
    print(f"Stopped at sequence: {response.stop_sequence}")
```

Note the two similar names. The reason `"stop_sequence"` tells you that one of your strings was hit, and the field `response.stop_sequence` tells you which.

*Part 3: trigger a tool call.* Add a tool definition, such as a `get_weather` tool, to `tools` and ask about the weather in San Francisco. A `stop_reason` of `tool_use` means Claude is calling a tool that your code has to run.

*Discussion.* Part 3 leaves work undone: executing the tool, formatting its result and managing the conversation. The tool runner does all three automatically, which makes it the better choice than a hand-written loop for most tool use implementations.